Before briefing a new shoot, a scriptwriter for a language-learning app wants to know why some of the company's Facebook videos work. Is it the opening line, the discount on offer, or the speed of the editing? Rewatching and annotating every clip would take days.

Lena, by Extuitive, a plugin in the Claude marketplace, breaks videos into these parts. Its listing says that for any video a user can get the spoken and on-screen hook (the opening meant to catch attention), transcript, overlay text, CTA (call to action), offer, message angle, awareness stage, proof types and pacing. The listing adds that these can be connected to performance to see which hooks, formats and angles win. The scriptwriter can pull the hooks and angles from past videos, compare them against results, and base the new brief on that comparison.